The Workspaces page (https://platform.claude.com/settings/workspaces) is where you create the new workspace that Enterprise Frontier Safeguards (EFS, beta) calls for on Claude Platform on AWS, even when you have workspaces already. If your organization has no Legacy Zero Data Retention arrangement, don't select the **Enterprise Frontier Safeguards** card at creation. The card needs your bucket, which you add afterward. Send the workspace no requests until EFS is turned on for it.